**`enum` and its capitalization exception**

`enum`, placed in the schema of a Claude structured outputs request, confines a value to a fixed set of options. Structured outputs are the Claude API feature, set with `output_config.format`, that makes a response follow a JSON schema. The restriction has one exception, and it depends on the model: capitalization on Claude 5.5 and earlier models. On those models, the limit to fixed options holds apart from capitalization.